**Q: Which rule shapes does the OpenShell prover give a definite answer on? My exact host got rejected under a wildcard ceiling rule.**

With NVIDIA OpenShell 0.1.2, per the `openshell-policy` quickstart in anthropics/claude-quickstarts, the prover decides two shapes when comparing a policy with its ceiling, the signed limit on network access. One is `protocol: rest` with `enforcement: enforce` and either an `access` preset or `rules` with method and path. The other has no protocol or `protocol: tcp`, so only host, port and binary. The `agentpolicy` tool follows the answer for both, and a no-protocol or tcp rule inside a REST ceiling rule exceeds it.

Your rejection is expected: an exact host under a wildcard-host ceiling rule gets `exceeds_boundary`, so use exact hosts in ceilings. `tests/test_real_prover.py` pins these answers, and CI runs it.